**I'm about to switch our telemetry to go directly to a new collector. Will developers notice anything, or does it apply silently?**

They'll see a prompt. When you add or change `OTEL_EXPORTER_OTLP_ENDPOINT` in the `env` block of a Claude apps gateway managed policy, Claude Code asks each developer to approve the endpoint in the security approval dialog before it applies the endpoint in an interactive session.

This covers both cases: introducing a direct-export endpoint for the first time, and later changing it to a different collector URL. Direct export, meaning sessions send telemetry to your collector instead of through the gateway's relay, needs Claude Code v2.1.265 or later on each developer's machine. Older clients continue exporting through the relay.